**Can I detect the project kind from its ID?**

*In our Claude Enterprise Compliance API results, some project IDs begin with `chan_`. I plan to switch on the prefix. Any objection?*

Use the `is_coordinated` field for this. It is `true` for a project in the new projects experience, where Claude coordinates work in one ongoing conversation, and `false` for a classic project, which bundles chats.

The pattern you noticed is real: new-experience projects have IDs starting with `chan_`, while classic ones start with `claude_proj_`. Still, project IDs are meant to be handled as opaque strings. Store them and pass them back unchanged, and let `is_coordinated` drive any logic that depends on the kind of project.